"Agents and workflows" is the last of the eight topic modules in the Claude Academy course "Claude on Google Cloud", which teaches Claude through Google Cloud's Vertex AI. After an introductory lesson of the same name, it covers Parallelization workflows, Chaining workflows, Routing workflows, Agents and tools, Environment inspection, and Workflows vs agents. Its quiz is followed by the course's final assessment quiz.